Fetching the output of a Claude API Message Batch from PHP has exactly one method. A developer might guess at the shorter name `results()`, but the PHP SDK defines no such method on `$client->messages->batches`. The only results method is named `resultsStream()`, and it takes the batch's ID as its argument.

```php
$entries = $client->messages->batches->resultsStream($batch->id);
foreach ($entries as $entry) {
    echo $entry->result->type, "\n";
}
```